Halfway through a careful prompt about a database migration, Tomasz hits the wrong key in Claude Code and a chunk of his text vanishes. His habit has been to draft prompts in a separate notes app so that slips like this can't cost him anything.

The Claude Code prompt has its own undo. Pressing `Ctrl+_` reverses the last input edit, and `Ctrl+Shift+-` does the same thing. Either one restores the previous input text together with the cursor position, so Tomasz gets his words back and the cursor returns to the spot where it was before the mistake.

The shortcut applies to edits of the text in the prompt input. After a stray deletion, he presses `Ctrl+_` and continues typing from where he was.